# Worked example: rotating, then retiring, an environment key

An operator runs Claude Managed Agents self-hosted sandboxes on Kubernetes from the Helm chart `cma-sandboxes`, in the namespace `cma`. The environment key is stored in the Secret `cma-environment`, and the dispatcher is the only component that reads it.

**Monday: rotation.** The operator creates a new key for the same environment in the Console and sets it as `NEW_KEY`, with the existing environment ID and base URL in `ENV_ID` and `BASE_URL`. Two commands put the key into use:

```sh
kubectl -n cma create secret generic cma-environment \
  --from-literal=ANTHROPIC_ENVIRONMENT_KEY="$NEW_KEY" \
  --from-literal=ANTHROPIC_ENVIRONMENT_ID="$ENV_ID" \
  --from-literal=ANTHROPIC_BASE_URL="$BASE_URL" \
  --dry-run=client -o yaml | kubectl apply -f -
kubectl -n cma rollout restart deployment/cma-dispatcher
```

The first rewrites the Secret and the second restarts its reader.

**Monday afternoon: waiting.** Several sessions that began before the rotation are still working, so the operator leaves the old key valid. The session tokens in those sandboxes were issued under the old key. Where revoking a key also ends the tokens issued under it, an early revocation would cost those sessions their work in progress. Once they have gone idle, the operator revokes the old key.

**Months later: retirement.** The team takes the install off the cluster, deleting the sandboxes before running `helm uninstall`. During cleanup the operator checks storage, because a sandbox claim left in place keeps its volume, and the cluster's `Retain` storage class keeps the backing disk. The environment is not moving to another cluster, so the operator revokes the current key as well. Had the environment been moving elsewhere, that final revocation would not have been called for.